**Should my keep-alive helper strip forced `tool_choice` and the thinking setting first?**

*I remember both being rejected alongside `max_tokens: 0`. The helper targets only Claude Fable 5.2.*

Your memory of those rejected combinations is right, but the helper needs no such step. On Claude Fable 5.2, Claude Fable 5.1 and their Mythos counterparts, forced `tool_choice` and `thinking.type: "enabled"` already return 400 errors by themselves. A prompt cache keep-alive re-sends the previous request with `max_tokens: 0`, and a request that succeeded on these models could not have contained either option.

Handle the conflicts that can really occur instead. Turn `stream` off for the keep-alive, and for structured outputs (`output_config.format`) or Message Batches, skip the keep-alive and use the 1-hour cache TTL.